Using Claude to choose tools, and not just to write code, was the advice of a hackathon team that had Claude work out which models gave the right output. They also had it build a pipeline for moving phone-scanned objects captured with Apple's RealityKit into their web app. Claude Opus 4.8 built their project from end to end and, for the length of the hackathon, operated the remote NVIDIA H100 on which the model ran. That project was Custom Universe, third place at the Claude Opus 4.8 Build Day hackathon.